**Can a camera overlay and a presentation layout coexist in Zoom?**

An app may want a presentation layout in the meeting while a user's camera also carries an overlay. The Zoom Apps SDK Layers API permits this pairing, since Camera Mode can run alongside Presentation mode (the `immersive` view with a `rectangle` cutout). Two immersive contexts at once are not possible: according to the Layers API reference in the Zoom plugin (anthropics/knowledge-work-plugins), Immersive Mode is limited to one at a time.